Reviewing his gateway's traffic, Dmitri prefers that folder paths and user names from his developers' coding sessions not travel on to the model provider. His plan is to disable the provider-side checking option and consider the matter closed.

A different setting is the right one. In Claude Desktop on third-party (3P) with an LLM gateway, `inferenceGatewayAutoModeServerChecks` (since version 4.16336.0) sends session details so the provider can check risky actions, but it is deprecated in favor of **Allow Auto mode**. To keep session details from your provider in Code, turn **Allow Auto mode** off.

The older key is unreliable for this goal because off will cover only shell commands outside Auto mode. Once Anthropic ends its built-in check of other risky actions, apps ignore off for those. Leaving the older key off also means Manual shell commands in the Claude tab get no check.